Who sees a plant's data through a community MCP server depends on hosting, which may be the publisher's cloud, the customer's own server or the customer's machine. Availability depends on transport: a server using local `stdio`, as opposed to a remote one, stops reaching the session once the machine that runs it is switched off. For these reasons hosting and transport are both required checks in the Tier 2 evaluation, part of the access ladder in the Claude for Manufacturing plugin's custom-connector skill.